`ANTHROPIC_API_KEY` must hold an Enterprise Admin API key with the right scopes when code works with Claude Tag Bundles, the named sets of access that Claude uses in Slack channels and workspaces. Reading requires the `read:claude_tag` scope. Making changes, such as attaching a Bundle, requires `write:claude_tag`. These scopes come in addition to the general prerequisites of the Claude Tag API, which is in beta and available to Claude Enterprise organizations only.